Misspelled dictionary keys keep slipping into a piano tuning service's customer chat, where care tips are assembled by hand as nested dicts. The developer wants named types instead.

Anthropic's Python SDK supplies them in `anthropic.types`. `SearchResultBlockParam` builds a `search_result` block, which is a citable piece of your own content. `TextBlockParam` does two jobs: it wraps the text inside a result's `content`, and it carries the customer's question.

```python
from anthropic.types import TextBlockParam, SearchResultBlockParam

client = Anthropic()
response = client.messages.create(
    model="claude-opus-5-6",
    max_tokens=1024,
    messages=[{"role": "user", "content": [
        SearchResultBlockParam(
            type="search_result",
            source="kb://piano-care",
            title="Piano Care",
            content=[TextBlockParam(type="text", text="Keep the piano away from radiators.")],
            citations={"enabled": True},
        ),
        TextBlockParam(type="text", text="Where should I place my piano?"),
    ]}],
)
```

The `citations` argument matters, since citations are disabled unless you switch them on. A result's `content` takes non-empty text blocks only, with no images or other media.